Sofia is a front-end designer who recently set up two small automations in Claude Code: one tidies files after edits, and one adds a note when Claude finishes. Both are quiet, and she can't tell whether either is doing anything.

These automations are hooks, user-defined shell commands that Claude Code runs at specific points in its lifecycle. To check what a hook did, she presses `Ctrl+O` to open the transcript view and looks for the outcome.

When a hook succeeds, any `systemMessage` text it returned appears there, though only on events that show it. For a `Stop` hook's `additionalContext` field, the thing to find is a `Stop hook says` line. To confirm that a hook ran at all, Sofia checks for its effect. For the formatter, that means opening the edited file and seeing whether it was reformatted.